A grant-tracking tool for nonprofits gets funding-page links from its own MCP server, yet the agent never manages to open them. Links that users paste into the chat load without trouble. The agent runs on self-hosted Claude Managed Agents with `web_fetch` turned on.

The difference is where each URL came from. An agent can fetch a URL only when it came from one of four sources: a user message, a custom tool result, a search result, or a fetched page. A URL that appears only in a system prompt, a file, or an MCP tool result doesn't qualify, and the funding links fall in that last group.

To make them fetchable, the application sends those URLs in a user message. Writing them into the system prompt or saving them to a file would leave the problem in place.